**Q: Any real numbers on how much compaction cuts peak context?**

Yes, from the Claude Cookbook tutorial on context engineering, published March 20, 2026. It ran one research task twice on the Claude API. The baseline agent, with no context management, peaked at 335,279 tokens. The run with compaction, which replaces older turns with a model-generated summary, peaked at 169,164 tokens and compacted once.

That run used the `compact-2026-01-12` beta and this configuration in Python:

```python
context_management = {
    "edits": [
        {
            "type": "compact_20260112",
            "trigger": {"type": "input_tokens", "value": 180_000},
        }
    ]
}
```

The 180,000-token trigger sat above the first batch of file reads (about 165K), so compaction fired only when the second batch pushed context past it. These figures describe that single workload.